Darnell is underwriting a warehouse purchase and has four doubts. The tenant list may not match the signed leases, the operating statement may not add up, the seller's marketing claims may be generous, and the loan papers contain dates he has not yet pulled out.

The Claude marketplace listing for CREparser Deal Review, a connector for Claude, names a task for each doubt. It can tie each rent roll unit out against its lease, which addresses the first. It can check a T12 operating statement's totals and NOI (net operating income) month by month. For the seller's claims, it tests an offering memorandum against the property's own documents. For the financing, it abstracts the loan, meaning it pulls out the terms, reserves and deadlines.